**Screen reader announcements in the Claude Code VS Code chat panel**

On extension version 2.1.236 or later, a screen reader announces four kinds of events in the Claude Code VS Code chat panel:

- **Replies**: each one once it's complete, with code blocks summarized as a line count.
- **Requests**: permission prompts, questions from Claude, and plans ready for your review.
- **Status changes**: for example, Claude starting work, being ready for input, or queuing your message.
- **Errors and consent prompts**: conversation errors, the usage-credits consent prompt, and the flagged-request prompt.